Add the storage bucket and encryption key, switch the feature on for a workspace, then verify the result: that sequence is how an organization on Claude Models on Google Cloud (Anthropic managed) enables Enterprise Frontier Safeguards, which is in beta. The work starts in the Google Cloud console, where you open the Claude Console and carry out the steps. Certain selections along the way are permanent, so decide on them before the first step.